**Q: We close the books at 00:10 UTC on the first of the month. Will Claude's cost report be final for the last day by then?**

Don't count on it. Cost data from `/v1/organizations/cost_report`, in the legacy Usage and Cost API for Claude Console organizations, is daily, and a UTC day appears only after that day has ended. At 00:10 UTC the final day of the month has ended, but it is also the most recent day, and the most recent day can be incomplete.

Treat that day's figure as provisional and pull it again later before reconciling. The day in progress is never part of the results, and the boundaries follow UTC, not your local time zone.